**Custom connector as a test method**

A custom connector is a Model Context Protocol (MCP) server that someone adds to Claude by entering its URL. Developers use one to test their server against the real Claude client before submitting it to the Connectors directory. Adding the server this way exercises it along the path users will take to reach it. Claude offers no separate staging environment for connectors, so these tests run in production.